A gym chain's agent sometimes tries to cancel a membership before it has found the member's account, and it then receives a bare error. The developer responsible also worries that cancellations run with nobody approving them.

Both problems appear in the tool-shipping checklist of `CONTRIBUTING-skills.md`, a template in Anthropic's single-agent-loop-kit. A tool is a function that the agent calls, and a precondition is something that must be true before it runs. The checklist requires that preconditions be checked inside the tool, and that the failure message tell the agent what to do next. It also requires that tools which change something be marked, so that they go through approval.

She moves the account check into the cancellation tool and has its failure message tell the agent to look up the account first. Because cancelling changes something, she marks the tool for approval.